**We already lock files down in SharePoint. If we turn on label blocking for Claude in Office, can it take over that job?**

No. Sensitivity label blocking lets an organization on an Enterprise plan choose Microsoft Purview sensitivity labels that Claude for Excel, PowerPoint, Word, and Outlook will not work with. It applies to members signed in with an account in that Claude organization. When it is enabled, Claude is restricted from reaching files with those labels even if the person using the add-in can normally open them. The setting does not cover every file or surface: pasted text, calendar items, and attached images, for example, fall outside it. Keep your own access controls in place, because label blocking should not replace them.